Hannah hands Claude Code long to-do lists for her documentation site. At the end of each turn she scrolls back, compares the list with what was done, and types "is that everything?" by hand. She wants that last check to happen without her.

A prompt hook on the `Stop` event does it. `Stop` is a per-turn event, and a hook with `type: "prompt"` has an LLM evaluate the situation before Claude is allowed to finish:

```json
{
  "hooks": {
    "Stop": [
      {
        "hooks": [
          {
            "type": "prompt",
            "prompt": "Evaluate if Claude should stop: $ARGUMENTS. Check if all tasks are complete."
          }
        ]
      }
    ]
  }
}
```

`$ARGUMENTS` stands for the hook input JSON. If the evaluating model answers `ok: false`, its reason goes back to Claude and the turn continues, unless the response also sets `impossible: true`, in which case the turn ends.